# The Anthropic SDK for Microsoft Foundry: an overview

Microsoft Azure AI Foundry is one route by which a TypeScript application can call Claude. The Anthropic SDK for Microsoft Foundry serves that route: it is a TypeScript library, published on npm under the name `@anthropic-ai/foundry-sdk`, that gives convenient access to the Claude API via Azure AI Foundry. It is distinct from `@anthropic-ai/sdk`, the package for the direct Claude API at api.anthropic.com.

## The client class

Work with the library starts from a client class named `AnthropicFoundry`, which is a named export of the package:

```ts
import { AnthropicFoundry } from '@anthropic-ai/foundry-sdk';
```

The constructor takes an options object that answers two questions: which Foundry resource the client uses, and how the client authenticates.

## Naming the resource

The `resource` option holds the name of your Foundry resource, as in `resource: 'example-resource'`. It appears in the constructor call under both authentication setups, so the choice of credential does not change it.

## Authenticating

Two authentication methods are available to an `AnthropicFoundry` client:

| Method | Constructor option |
| --- | --- |
| API key | `apiKey` |
| Azure AD (Microsoft Entra) authentication | `azureADTokenProvider` |

Azure AD and Microsoft Entra refer to the same authentication method here. It is used instead of an API key, so a client set up this way receives `azureADTokenProvider` and `resource`, while a client set up with a key receives `apiKey` and `resource`.